# Exercises: predict the next request from the Python thread helper

These exercises use the Python SDK's helper for message threads, a Claude API beta that stores a conversation so that continue requests send only new messages. A create request starts a thread with the full conversation. A staged message is one added with `thread.append(...)`, or given when the helper was created, that is waiting to be sent.

**1.** You stage message A with `thread.append(...)`, then pass message B to a send call. The response has `stop_reason: "refusal"`. You now send a rephrased message C. What goes out?

*Answer.* A create request for a new thread. It holds the conversation from before the refused turn, then A, then C. The helper took B back and A stayed staged. Had A been the cause of the refusal, you would start a new thread from `thread.params` with A removed.

**2.** You pass message D to a send call, and an API error comes back before any response starts. Does the helper still hold D?

*Answer.* No. A call that fails before a response starts drops the messages given to it, so your code must send D again.

**3.** A response stops with `pause_turn`. What call resumes it?

*Answer.* `send()` with no messages:

```python
thread.send()
```

The same empty call resends a turn whose stream ended partway, which the helper never retries by itself.

**4.** Turns one and two each carried a `cache_control` breakpoint. You call `thread.fork()` and send a new message, also with a breakpoint, on the copy. Which breakpoints are in that first request?

*Answer.* The one on the new message remains, along with anything on `system`, `tools` and the top-level `cache_control`. The helper leaves out the breakpoints of turns one and two because it is sending those turns again, as it also does in a replay.